# Troubleshooting: Update User Profile in the Claude API

These entries cover `POST /v1/user_profiles/{user_profile_id}`, the Claude API endpoint that edits a user profile, which is the record of an entity that a platform serves.

**`external_user_details` isn't accepted, although the values look valid.**
Look at the beta header on the request. Two legacy beta headers, `user-profiles-2026-03-24` and `user-profiles-2026-08-18`, don't accept this parameter. A client still sending either one can't update these platform-stated details about the entity.

**A metadata update is too large.**
Three limits apply to `metadata`. The map can have 16 keys at most, a key can be up to 64 characters long, and a value can be up to 512 characters long. Values are strings, so count the characters of anything that was serialized into one.

**A rename doesn't go through.**
Check the length of the string. `name` is an optional string or null, and a string must have between 1 and 255 characters. An empty string falls below the minimum.

**The name stayed the same after an update.**
The stored name is replaced only when `name` is present in the body. Leaving it out keeps the old name, which is the intended behavior. A rename needs a body such as this one:

```json
{ "name": "Example User" }
```

**The access type changed during an unrelated edit.**
Inspect the body that was actually sent. `access_type`, a `UserProfileAccessType` or null, replaces the stored access type whenever it is present. Omit the field from requests that aren't meant to change it.